`client.beta.sessions.create` starts a Claude Managed Agents session from the Python SDK's beta namespace. A session references an existing agent and provisions the sandbox. The `agent` argument is a dict with `"type": "agent"` plus both the agent's `id` and its `version`. The `environment_id` argument takes the environment's id, and `title` labels the session.

```python
session = client.beta.sessions.create(
    agent={"type": "agent", "id": agent.id, "version": agent.version},
    environment_id=environment.id,
    title="Fraud review",
)
```

Here `agent` and `environment` are the objects returned by `client.beta.agents.create` and `client.beta.environments.create`.